**Two copies of `tool_use.input`**

`tool_use.input` is the set of arguments in a Claude API tool call. An application may hold a normalized copy for running the tool, but on models with preserved thinking, such as Claude Fable 5.2 and Sonnet 5.5+, the replayed history carries the original as the API produced it. Assistant text blocks likewise go back untrimmed. Altering either one is an edit that invalidates later `thinking` blocks. In this Python sketch, `normalize` and `run_tool` are the application's own functions:

```python
import copy

args = normalize(copy.deepcopy(tool_use["input"]))
result = run_tool(args)  # tool_use itself is replayed unchanged
```